**Dropping the SDK for hand-built requests**

Suppose an application stops using the TypeScript SDK and starts sending its own HTTP requests to the Claude API. The automatic summarizing it had from the beta `compactionControl` option does not carry over, since that behavior ran on the client inside the tool runner and has no direct HTTP counterpart. What the application should adopt is compaction handled on Anthropic's servers, known as server-side compaction.